Priya leads a small team that is putting Zoom meetings inside a desktop app, and she wants to divide the reading among her developers. She needs to know how the reference material is organized before she assigns anything.

The partner-built Zoom plugin for Claude, kept in the GitHub repository anthropics/knowledge-work-plugins, has a module map for the Electron Meeting SDK. It is the file `partner-built/zoom-plugin/skills/meeting-sdk/electron/references/module-map.md`, and it sorts the Zoom Electron SDK module reference files into four groups:

- **Bootstrap and auth**, with three files
- **Core meeting controls**, with six files
- **Settings**, with five files
- **Advanced/optional**, with six files

Because every listed file sits under one of these four headings, Priya can hand each developer a group. One person might take Bootstrap and auth together with Settings, while two others split Core meeting controls and Advanced/optional.